A Terraform configuration that needs to read the users of an Anthropic organization can get them from the Anthropic Terraform provider, which is public beta software kept in the anthropics/terraform-provider-anthropic repository on GitHub. The users arrive in an attributes list named `items`, which the configuration reads but cannot set. The data source that supplies this list is `anthropic_organization_users`.

```hcl
data "anthropic_organization_users" "members" {}

output "members" {
  value = data.anthropic_organization_users.members.items
}
```